**How older Claude Code versions handled a missing directory for background sessions**

A background session that appeared to launch and then turned into a failed row in agent view, after its directory was removed mid-startup, was the behavior of Claude Code before v2.1.257. A separate change concerns directories that were missing even before you started the session. Until v2.1.281, those produced the same `working directory no longer exists or is not accessible` text as a removal during startup. Since that version, an already-missing directory gets its own wording: `could not be resolved on disk`.